"How does my server know this login token wasn't forged?" asks a developer building a chess-coaching site where students enter with their Claude account.

The answer is the signature. With Sign in with Claude, a Beta Service whose behavior can change during the beta, every sign-in produces an ID token that Anthropic signs, so the app can check that the token is real. Two signing algorithms exist: ES256 and RS256. The chess site hasn't touched any signing option, so its tokens carry ES256 signatures. ES256 is the default for an app, and Anthropic keeps using it until the app is switched to RS256 in the Claude Console. The developer should therefore set up verification for ES256 unless the app has been switched.